To set cost codes on Claude projects from its own systems, an Enterprise organization first has the Primary Owner create a key in Organization settings > Organization > API, with the scopes `read:project_tags` and `write:project_tags`. That key works with the Admin API, which is in beta for project tags and may change its paths and names. Through it a script can set a project's tags, list tags, and add values to a list. Creating tags, creating projects, and archiving values aren't possible this way.